Marta teaches secondary-school geography and has an idea for a small AI project of her own, but she is staring at an empty folder with no sense of which files belong in it. The AI School by MakeBox plugin in the Claude marketplace includes a component for this, called project-starter. It helps a learner start their own AI project, and it does so with two things from AI School by MakeBox: a project structure in Markdown and prompts that can be copied. It is meant for tasks such as setting up a project folder or writing an AGENTS.md file. For Marta, this means asking for help with the folder setup, then working from the Markdown structure and the copyable prompts.